Ending dynamic workflow runs early in Claude Managed Agents (beta) is a request made to the agent in plain language. The client sends a `user.message` with text such as:

```text
Stop your workflow runs.
```

An interrupt is no substitute, because `user.interrupt` stops the agent's turn without ending any run. A session that is `idle` with `budget_reached` rejects the message with a 400 until its budget is raised or removed. Each run stopped this way ends with `result.type: "stopped"`.